A map, dictionary, or record type describes an object without naming its keys, which does not fit Claude structured outputs, where every key has to be listed. What happens next depends on the SDK language. Python and TypeScript pass the field along with empty `properties`, so only `{}` can come back. An SDK error is the outcome in two languages: Java and Ruby.